A graduate student maintaining his lab's analysis code has subscribed to a Voyage AI embedding model on AWS Marketplace and copied the package's ARN. Nothing is running yet, and he would rather follow a ready-made procedure than write the deployment from scratch.

For this second step, deploying the model package, the Claude Cookbooks embeddings guide recommends a provided notebook named `deploy_voyage_code_2_sagemaker.ipynb`. It lives in the `notebooks` folder of the voyage-ai/voyageai-aws repository on GitHub. The guide recommends running it in SageMaker Studio: he creates a JupyterLab space, uploads the notebook into it, and continues from there. The ARN he copied is the Product Arn shown after *Continue to configuration*, and it must be the one matching his selected region, since it is required for creating a deployable model using Boto3.